Rosa, a technical writer, has drafted a URL that should start Claude Code with a prepared question. So far her only way of testing it has been to publish the wiki page, click, spot a typo, and publish again.

A Claude Code deep link, a URL with the `claude-cli://` prefix, can be tried without putting it on any page. Rosa can paste it into her browser's address bar, or open it from the shell with her operating system's URL-opening command. On macOS that is the built-in `open` command:

```bash
open "claude-cli://open?q=Check%20recent%20commits%20to%20main."
```

Both routes rely on the `claude-cli://` handler, which Claude Code registers once she has sent a prompt in an interactive session on that machine.